**A `Warning:` line and a fallback to `evals/`**

If `claude plugin eval` in Claude Code prints a `Warning:` line and uses `evals/` despite a custom eval directory being configured, the likely cause is an unusable directory value in the plugin's manifest. Only relative paths built from plain directory names work, `qa` and `quality/evals` being examples; an absolute path or one with `..` in it is rejected. The warn-and-fall-back behavior belongs to `experimental.evals` in `plugin.json`. Supplying such a path on the command line produces an error, which is how `--eval-dir` handles it.